**Timeline: the context for T. Rowe Price's adoption of Claude**

**Nearly 90 years of research practice.** Eric Veiel is President, Co-head of Global Investments, and Chief Investment Officer at T. Rowe Price. He presented Claude as an extension of a research process that has served the firm's clients for nearly 90 years. In his words, "Claude lets our investment professionals cover more ground and go deeper on what matters."

**August: the AI leadership model.** Ahead of the Claude expansion, T. Rowe Price announced an AI leadership model. It puts AI leaders inside two parts of the business, Investments and Global Distribution. It also gives T. Rowe Price Labs the job of evaluating AI and scaling it across the firm. T. Rowe Price Labs is the company's enterprise AI and data innovation hub.

**September 10, 2026: the Claude expansion.** T. Rowe Price, a global investment management firm, joined Anthropic in announcing that Claude would be extended across the firm's investment organization. All of the firm's uses of Claude in its investment process run under the leadership model from August.

**Alongside the rollout: broader AI efforts.** The Claude work is one part of a wider set of AI activities at T. Rowe Price. Those activities include training, talent development, and responsible-use guidance. Their purpose is to help associates grow confident with AI while human judgment and client focus remain front and center.